Writing a runbook for a school bus routing product, an engineer reaches the line "if Anthropic refuses the bucket, do what?" and needs more than "try again."

Registering an Amazon S3 bucket through the Admin API for Enterprise Frontier Safeguards (EFS, in beta) customer-owned storage can fail for several reasons, including these three:

- **Not approved.** The organization is able to send these requests, but Anthropic hasn't approved it to use customer-owned storage. The response directs you to your Anthropic account team.
- **Not eligible.** `error.details.error_code` equals `organization_not_eligible`, which means customer-owned storage isn't available to the organization.
- **Already registered.** A second registration of one bucket is refused. `GET /v1/organizations/external_storage` lists the External Storage records, Anthropic's records of your buckets, so the existing one can be found.

The engineer gives each case its own runbook entry and adds a general one, since other causes are possible.